**Q: Which Compliance API event shows domain edits to the Claude Science allowlist?**

Look for the update type `claude_science_network_allowlist_changed`. It appears inside the `updates` array of a `ClaudeOrganizationSettingsUpdated` activity returned by `GET /v1/compliance/activities`, and it means that the hostnames on the organization's network allowlist for the standalone Claude Science desktop app were changed.

One condition matters when you interpret it: the organization's allowlist applies to members while the organization manages it. Whether the organization manages the list, or each member manages their own, is a separate setting, and changes to that setting are logged as `claude_science_managed_network_allowlist_enabled`. Read the two types together to know both what was on the list and whether the list was in force for members.